Before any outreach goes out, Claude shows a preview of exactly who will be reached and holds off until the user approves, according to the Claude marketplace listing that describes this feature. The outreach may be one message to one customer on the channel that customer uses, or a campaign aimed at an entire audience. The product offering it is the MyChatBot connector, which runs a business's AI sales agent from Claude.